Lena's invoice pipeline asks Claude for JSON that matches the same C# class thousands of times a day. To avoid rebuilding the description of that class on every request, she was about to write a static cache of her own.

Upgrading the Anthropic C# SDK to 13.19.0 or later makes that cache unnecessary. Version 13.19.0, released on 2026-12-09, changed the structured output helpers `CreateJsonFormat<T>` and its beta counterpart `CreateBetaJsonFormat<T>`. Both infer a schema from the type `T`. Since that release they infer it once and return the same `Schema` on later calls, which allocates less memory for each structured output call.

One property of the result deserves her attention: the returned `Schema` is read-only. Lena can call the helper for each invoice, but she cannot modify the schema that she gets back.